**It's February 8, 2027 in my test clock, and an Access Transparency checkpoint has no ML-DSA-65 signature. Pass or fail?**

The missing ML-DSA-65 signature alone is no reason to fail it on that date. A custom verifier for Anthropic's transparency log (beta) that supports ML-DSA-65 should require that signature in addition to the ECDSA one, with one allowance: before February 12, 2027, accept a checkpoint that lacks it. The ML-DSA-65 key, `acf4766b`, starts signing on February 5, 2027, so the allowance runs one week past the start.

In your tests, February 8 falls inside that window, and the checkpoint is accepted as long as it passes the rest of the signature check. Move the clock to February 12 or later and the verifier should require the ML-DSA-65 signature too.